**Which cut-off strings can be lengthened, and which cannot**

Tool inputs and results in a Claude Enterprise local session transcript have adjustable byte caps, while ordinary text does not. When the Compliance API shortens a tool string, it stops on a character boundary and adds a notice inside the string itself, such as `…[truncated; pass tool_result_max_bytes=-1 for the server max]`. Content of a `text` block is held to a fixed server maximum of about 1 MiB that no request parameter changes. In both situations the block reports the cut with `"truncated": true`.